Centralized Management is the enrollment that lets you create a key working across all organizations under a parent organization. The parent must be enrolled and must include a Claude Enterprise organization. Without that, create a key in each organization, because an Enterprise Admin API key created in claude.ai is for your organization only. Existing keys from claude.ai or the Claude Console that already work across all organizations keep that access.